Participant confidentiality is a stated condition of how trial sites keep their records. Every site taking part is to hold suitable medical and research records for the trial, meeting ICH GCP (Good Clinical Practice from the International Conference on Harmonisation) along with the regulatory and institutional rules that protect confidentiality. This expectation appears under the heading "10.1.9 Data Handling and Record Keeping" in the file `FDA-Clinical-Protocol-Template.md`, the NIH/FDA Phase 2 and 3 IND/IDE protocol template used by the clinical-trial-protocol skill in Anthropic's anthropics/healthcare GitHub repository.